**How to judge a subagent's model and effort**

*Q:* I swapped the subagents in my Claude API system to a different model at lower effort, and each subagent request now returns sooner. Good enough to ship?

*A:* Making the swap is legitimate, but that measurement doesn't settle it. Subagents are the separate requests that handle independent subtasks, and their model and effort are a choice you make apart from the main agent's, matched to what the subtask demands. The verdict should come from the whole task: its total seconds, its quality and its cost. A subagent's own numbers are the wrong basis, so run your eval end to end on the full configuration and compare those three results.